**How long can a foreground Bash command run in Claude Code?**

*Our integration suite takes 15 minutes and keeps hitting the timeout. What knobs exist?*

Every foreground Bash command has a timeout, and Claude passes a `timeout` parameter on a call when it wants more than the default. Two environment variables, both in milliseconds, control the limits:

- `BASH_DEFAULT_TIMEOUT_MS` applies when Claude passes no timeout. It defaults to two minutes.
- `BASH_MAX_TIMEOUT_MS` caps what Claude can request. It defaults to ten minutes.

To let Claude request up to 20 minutes, raise the cap:

```bash
export BASH_MAX_TIMEOUT_MS=1200000
```

Should `BASH_DEFAULT_TIMEOUT_MS` be the larger of the two, its value serves as the ceiling.